# Lookalike names: telling similar settings apart on self-hosted Claude Managed Agents

Several settings of a self-hosted Claude Managed Agents server differ by a word or two and control different things.

## `limits.stream_idle_timeout` and `limits.model_call_timeout`

Both concern a model call. The first watches for silence: when a response delivers nothing for `5m` (the default), the server abandons that attempt. The second covers the whole call with its retries, and the server cancels the call after `20m` by default. A third name, `limits.event_stream_idle_timeout`, is about a client's event stream, which the server closes after `10m` without an event by default.

## `workflows.max_live_threads` and `workflows.max_live_threads_per_run`

A workflow run starts agents of its own. The `_per_run` setting caps the agents that one run has at once (default `64`), and the rest wait. The shorter name caps them across all of a session's runs (default `128`). The two share a ceiling: `128` with `store.backend: memory` and `2000` with `store.backend: postgres`. On `memory`, the session-wide default is already the highest value.

## `workflows.max_live_threads` and `limits.max_live_subagent_threads`

These are separate counts. Workflow agents use up the first and leave the second, which defaults to `25`, untouched. On `postgres`, workflow agents also have a limit of their own, equal in size to `scheduler.max_concurrent_turns`.

## `workflows.max_agents_per_run` and `workflows.max_open_runs`

One counts agents and the other counts runs. By default, a run can start `1000` agents in total, and a session can have `10` runs open.